**We're building a support system where incoming emails automatically kick off actions, and the mail comes from anyone on the outside. Does the Resend plugin for Claude have anything aimed at that?**

The skill you want is `agent-email-inbox`, one of five skills in the Resend plugin from the Claude plugin marketplace. It is meant for building any system where email content triggers actions. The cases it names are AI agent inboxes, automated support handlers, email-to-task pipelines, and any workflow processing untrusted inbound email. Your project matches two of those directly: it is an automated support handler, and mail arriving from outside senders is untrusted inbound email.